**Q: Our Claude organization has a custom retention period set. That carries over to the Google Docs and Sheets sidebar automatically, right?**

No. Claude for Google Workspace, the beta Claude sidebar in Google Docs, Sheets, and Slides, does not inherit custom data retention settings that your organization may have set.

Standard retention applies: inputs and outputs from the extension are deleted from Anthropic's systems within 30 days. There are exceptions to that window, and the help article "How long do you store my organization's data?" describes them.

This is separate from the chat history you see in the sidebar, which is stored locally in your browser per file and can be cleared from the sidebar's Settings.